**Who makes the call in an Inference hooks file check: Anthropic or us?**

*Quick one. Our Claude Enterprise admin mentioned "file checks", and I took that to mean Anthropic scans uploads and rejects the bad ones. Right?*

The decision is yours. File checks for Inference hooks arrived in beta on December 4, 2026 for Claude Enterprise organizations. With them, your organization's own AI security server answers allow or deny for a file that a member uploads on claude.ai, and it does so before the file is stored. Keep two limits in mind. The feature launched as a beta, and it applies to some of the files that members upload, so not every claude.ai upload passes through your server.